"Web: SharedArrayBuffer and Gallery View" is a reference file in the partner-built Zoom plugin for Claude, which lives in the anthropics/knowledge-work-plugins GitHub repository. It belongs to the plugin's material on the Zoom Meeting SDK for Web. Its opening claim is that many Meeting SDK Web issues that mention gallery view or performance are caused by missing cross-origin isolation, the state that a browser reports through `crossOriginIsolated`. The file then covers questions to ask, symptoms, fixes and a debug checklist.